CIDR ranges and single addresses are the two forms that an IP allowlist entry can take, in IPv4 or IPv6. `203.0.113.5` allows one address, while `203.0.113.0/24` and `2001:db8::/32` each allow a range. A range can be no broader than `/8` for IPv4 or `/32` for IPv6, and one list stores up to 1,000 entries. These format rules apply to IP allowlisting, the beta feature that restricts covered requests to a Claude Platform or Claude Enterprise organization to listed addresses.